Adspirer Social Ads is a plugin listed in the Claude marketplace and made by Adspirer. Its job, according to the listing, is to let a user run paid advertising on two platforms from inside Claude: Meta Ads, which covers Facebook and Instagram, and TikTok Ads. The work goes through Adspirer's hosted Social Ads MCP server, where MCP stands for Model Context Protocol.